**An event type vanished after an endpoint update**

An endpoint that received both `external_key.failed` and `external_key.recovered` gets only the first after an update with this body:

```json
{
  "enabled_events": ["external_key.failed"]
}
```

The types you send take the place of the entire previous list. Sending no types is the exception, since an empty list leaves the existing ones untouched, so halting deliveries requires `"state": "disabled"` or deleting the endpoint. This is how `enabled_events` works in Admin API updates to organization webhook endpoints, in beta on the Claude API.